Strict tool use can be seen at work in a booking system whose function takes `passengers: int`. With `strict: true` on the Claude API tool, on a supported model such as `claude-opus-5-6`, the value arrives as a number:

```
passengers: 2
```

A tool without strict mode might be handed either of these instead:

```
passengers: "2"
passengers: "two"
```

Both are strings, which is the wrong type for an `int` parameter. The guarantee of type-safe parameters covers responses whose stop reason is `tool_use`.